**Q: Sonnet 5.6 has a higher version number than Opus 5, so it can serve as Opus 5's advisor, correct?**

No. In the Claude API's advisor tool (beta), no Sonnet model is a supported advisor for a Claude Opus 5, Opus 5.5 or Opus 5.6 executor, nor for Claude Fable or Claude Mythos executors at versions 5, 5.1 and 5.2. The executor is the task-running model in the top-level `model` field, and the advisor is the model it consults. Pairing `claude-opus-5` with a Sonnet advisor returns a `400 invalid_request_error`.

Claude Sonnet 5.6 (`claude-sonnet-5-6`) does advise nine executors: Sonnet 5.6, 5.5, 5 and 4.6, Opus 4.8, 4.7 and 4.6, and Haiku 5.5 and 4.5. It can therefore advise Opus models, but only those three from the 4.x line.